**Which `require` lines belong at the top of a Ruby script that traces Claude API calls with OpenTelemetry? So far I only have the Anthropic one.**

You need two. The Anthropic Ruby SDK loads with `require "anthropic"`, and the OpenTelemetry SDK loads with `require "opentelemetry/sdk"`:

```ruby
require "anthropic"
require "opentelemetry/sdk"
```

Note the slash in the second path. With both libraries loaded, the script can call `OpenTelemetry::SDK.configure` to register a tracer provider, which is the OpenTelemetry object that tracing runs through, and then build its client with `Anthropic::Client.new`. Make sure the registration happens before the first Claude API call that you want traced.